**Spotting a stale record or mismatched key pair at MCP Registry login**

An outdated proof record and a private key that does not pair with the published public key can each lie behind a signature mismatch in DNS or HTTP authentication to the official Model Context Protocol (MCP) Registry, which is in preview. Identifying the problem is easier with a view of which keys the Registry attempted, set beside the key the publisher intended. The Registry provides this in its error for `mcp-publisher login dns` and `mcp-publisher login http`, as fingerprints of the published keys it tried.